**One handler, several possible body shapes**

A refused revocation in the Claude Platform OAuth beta can reach your back end in three shapes. The common one is HTTP 400 with a JSON error code and description. The others carry only a status, with a body that is either not JSON or JSON containing an object where the code would be. The token and PAR (pushed authorization request) endpoints can also skip their normal format. Fall back to the HTTP status whenever the body has no string `error`, as this JavaScript does:

```javascript
function hasOAuthError(text) {
  try {
    return typeof JSON.parse(text)?.error === "string";
  } catch {
    return false; // go by status
  }
}
```